**Is `"docx"` a valid attachment kind in hillclimb?**

No. In the hillclimb state schema (v2), an `Attachment` has the shape `{ kind?, ref, alt? }`, and `kind` accepts nine values: `"image"`, `"svg"`, `"html"`, `"pdf"`, `"json"`, `"text"`, `"code"`, `"file"` and `"url"`. A Word document falls under `"file"`, which covers docx, pptx and anything else.

```json
{ "kind": "file", "ref": "inputs/brief.docx", "alt": "Project brief" }
```

The `ref` string says where the artifact is, and `alt` is an optional string. You can also leave `kind` out, in which case it is inferred from `ref`:

```json
{ "ref": "inputs/diagram.svg" }
```